**Q: I use Docs daily and Sheets and Slides now and then. Do I have to add three Claude extensions?**

No, one is enough. A single install of Claude from the Google Workspace Marketplace adds it to Google Docs, Google Sheets, and Google Slides. After installing, reload any files you already have open, and Claude appears under the Extensions menu in all three apps.

Claude for Google Workspace is in beta for Pro, Max, Ultra, Team, and Enterprise plans, and you need a Google account that is allowed to install Marketplace apps. If an admin has already installed it for you, skip the install and go to Extensions > Claude > "Open Claude".